**A parent domain does not cover its subdomains**

It is easy to assume that allowing `example.com` also allows `docs.example.com`. In Claude Managed Agents with `limited` networking, that assumption is wrong: a web tool's `allowed_domains` entry of `docs.example.com` falls outside a host list of `["example.com"]`. The matching rule stated on October 7, 2026 explains why. Unless it begins with `*.`, each entry names exactly one host in the environment's `allowed_hosts`.